**Q: I'm about to try the board-minutes skill from Anthropic's claude-for-legal repo for the first time. What documents should I have ready?**

Have the meeting agenda and whatever went to the directors beforehand. In Step 3 (Materials), the board-minutes skill in the corporate-legal plugin tells Claude to ask for the agenda, any pre-read materials, and any board slides or management presentation. It wants these because they are where the agenda items and any resolutions come from, and the slides are used to fill in the summary of each agenda item. The agenda doesn't need to be polished. The skill's prompt to the user says, "Even a rough agenda is enough to structure the minutes."